**Which Claude Fable model costs $8 in and $40 out**

A workload of one million input tokens and one million output tokens costs $60 USD on Claude Fable 5.1: $10 for input and $50 for output. The same token counts come to $48 USD at rates of $8 per million for input and $40 per million for output. Those lower rates belong to Claude Fable 5.2, model ID `claude-fable-5-2`, which is the cheaper of the two models per token.